`BinaryContent` can appear in a Claude Files API upload either implicitly or explicitly. The Anthropic C# SDK (12.41.0 or later, no beta header) converts a `Stream` or a `byte[]` to it automatically. Building the object by hand is the route for setting the file name and content type, using the properties `Stream`, `FileName` and `ContentType`.

```csharp
// Implicit conversion from byte[]
var shortForm = new FileUploadParams { File = File.ReadAllBytes("doc.pdf") };

// Built by hand
var longForm = new FileUploadParams
{
    File = new BinaryContent
    {
        Stream = File.OpenRead("doc.pdf"),
        FileName = "doc.pdf",
        ContentType = new("application/pdf"),
    },
};
```